**`continue_unthreaded` as an exit from replays**

`continue_unthreaded` does more than its option name, `unsupported_request_behavior`, implies. In the SDK thread helper for Claude message threads (beta), it also governs what follows a replay that didn't help. A replay resends the full conversation in a create request. If the very next continue request again returns `thread_not_found`, the API might be unable to store that conversation. A helper created with `continue_unthreaded` gives up the `thread` parameter at that point. A helper created without it keeps replaying, turn after turn.